# What a resume reuses on a message thread

A resume, which continues a turn that stopped early on an Anthropic Go SDK message thread (beta), reuses the params of the call that stopped, including its credentials. The reuse covers that one request only. Per-call values must be passed again after any failed call or broken stream, and also when you pass a token or disable resumption. `FallbackCreditToken` and request options are not among the reused values.